# Decision guide: workflow or agent on the Claude API

Applications built on the Claude API can be structured in two ways. A workflow is a fixed sequence of steps that the developer defines in advance. An agent has no such sequence: the developer supplies Claude with a goal and a set of tools, and Claude works out how to combine those tools to reach the goal.

**Do you know the exact steps?** If you can write down every step needed to complete the task, build a workflow. If you are not sure what the steps should be, build an agent.

**How varied are the requests?** Agents fit applications whose tasks are varied and unpredictable. You create the agent once, confirm that it works reasonably well, and deploy it against a wide range of problems.

**Will the user steer the process?** An agent can change its approach in response to a user's feedback and preferences, which would be difficult with a rigid workflow. It can also notice a missing input. A Claude agent with date tools, asked "When does my 90-day warranty expire?", asks for the purchase date before it calculates anything.

**How much do reliability and cost matter?** Flexibility has a price. Completing tasks reliably and economically is often harder with an agent.

| Situation | Choose |
|---|---|
| The exact steps are known | Workflow |
| The steps are uncertain | Agent |
| Tasks are varied and unpredictable | Agent |
| The application must respond dynamically to users | Agent |

Whenever the table points to an agent, weigh that choice against the trade-offs in reliability and cost.